**Building a chat UI on Claude Platform on AWS with a model picker and a live token estimate. How many IAM actions is that?**

Up to four, all in the `aws-external-anthropic` namespace:

| UI feature | Route | Action |
| --- | --- | --- |
| Fill the model picker | `GET /v1/models` | `ListModels` |
| Look up one model | `GET /v1/models/{id}` | `GetModel` |
| Token estimate | `POST /v1/messages/count_tokens` | `CountTokens` |
| Send the message | `POST /v1/messages` | `CreateInference` |

Token counting is the one to watch. Its path sits under `/v1/messages`, but it has a dedicated action, so granting `CreateInference` does not authorize it. Add `CountTokens` to the role explicitly. You can skip `GetModel` if the UI never fetches a single model by ID.